**Q: Since font sizes and rounding flex with the template, I take it every rule in Anthropic's pitch-deck skill can be overridden by the template's style?**

No. The pitch-deck skill in Anthropic's financial-services repository lists six MUST requirements that are non-negotiable regardless of template. All text needs sufficient contrast with its background. Tabular data must be actual table objects, not tab-separated text. Pasted charts and tables have to fill their designated area. Formatting must be consistent, with matching bullets within a section and one font size for same-level boxes. All content stays within the slide edges. Finally, no placeholder formatting is retained: colored instruction boxes are removed, and the main body uses dark text on a light background per the template.